"Self-hosted Agent Proxy" and "Agent Proxy" name two separate things in Claude Code. The self-hosted Agent Proxy, in public beta, is one that you run in your own network, between the sessions of your self-hosted environment and the services they call. Agent Proxy, without the qualifier, is run by Anthropic and serves Anthropic-hosted environments. They differ both in who operates the proxy and in which kind of environment it is for.